**Q: What's a sound way to sync Claude Managed Agents definitions from CI with the Anthropic CLI?**

Use `ant apply` in two modes, from the directory holding `claude-lock.json` (the file recording resource IDs, normally at the repo root).

On pull requests, print the plan and change nothing:

```sh
ant apply --dry-run agents environments
```

Only on push to the default branch, apply it:

```sh
ant apply --yes agents environments
```

`--yes` is the approval flag, and on the default branch the merge is that approval. Afterwards, commit `claude-lock.json`.

Name the resource directories that your project has, here `agents` and `environments`, and avoid `.`. A walk of `.` also applies look-alike files elsewhere in the repository. Use `ant` 2.18.0 or later, since earlier versions can refuse some agents and deployments.